**How do I send a PDF inline to the Claude Messages API when it has no URL?**

*My PDF isn't hosted anywhere. What does the request look like if the bytes go in the call itself?*

Encode the file as base64 and put it in a `document` content block whose source has type `base64` and media type `application/pdf`. Follow it with a `text` block holding your question. The encoded PDF travels inside the request. In the Python SDK, with `pdf_data` holding the base64 string:

```python
client = anthropic.Anthropic()
message = client.messages.create(
    model="claude-opus-5-6",
    max_tokens=1024,
    messages=[
        {
            "role": "user",
            "content": [
                {
                    "type": "document",
                    "source": {
                        "type": "base64",
                        "media_type": "application/pdf",
                        "data": pdf_data,
                    },
                },
                {"type": "text", "text": "What are the key findings in this document?"},
            ],
        }
    ],
)
print(message.content)
```